**Q: Split-horizon DNS here. Anthropic sees our git server under a public name, but our Claude Code self-hosted runners have to use the internal one. Fix?**

Add `--git-host-rewrite <from>=<to>` to the runner command. The flag exists for this case in Claude Code self-hosted environments, which are in public beta on Team and Enterprise plans. It replaces the external hostname in the repository URL with the internal one before the clone, and you can repeat it.

Order matters if you also clone over SSH. Host rewriting runs first, so `--git-ssh-rewrite` has to name the internal hostname:

```
--git-host-rewrite git.example.com=git.internal.example.com
--git-ssh-rewrite git.internal.example.com
```

Here `git.example.com` is the name Anthropic reaches, and `git.internal.example.com` is the name your runners use.